**Choosing a Skill in the Dart and Flutter Plugin for Claude**

The Claude plugin marketplace lists Dart and Flutter as the official Claude plugin for Dart and Flutter. It installs the Dart MCP server together with Flutter/Dart Skills, for developers who build natively compiled mobile, web, desktop and embedded-device applications from a single codebase. Each skill fits a particular task, so the choice begins with the task at hand.

**Is the program a command-line tool?** The matching skill is dart-build-cli-app, intended for work such as CLI tools and console utilities (CLI stands for command-line interface). It handles questions about how to structure the entrypoint, which architectural patterns to follow, exit codes, stream routing and spawning subprocesses.

**Is the code failing at runtime?** That case belongs to dart-fix-runtime-errors. It uses get_runtime_errors and lsp to fetch an active stack trace, locate the failing line and apply a fix, and it verifies the resolution via hot_reload.

**Should the code move off `package:matcher`?** The dart-migrate-to-checks-package skill finds its use here. It replaces `expect` and similar functions from `package:matcher` with the equivalents in `package:checks`.

**Is the need some other part of testing?** The plugin's skills also include dart-add-unit-test, dart-generate-test-mocks and dart-collect-coverage, whose names point to unit tests, mock objects and coverage respectively.